**Uploading a Plugin from the command line**

To add a Plugin to a Claude Enterprise organization from a shell, put an Admin API key with the `write:plugins` scope in `ANTHROPIC_API_KEY` and attach the files as parts named `files[]`. A part named plain `files` is not read, and the upload must include the manifest `.claude-plugin/plugin.json`.

```bash
curl https://api.anthropic.com/v1/organizations/plugins \
    -H 'Content-Type: multipart/form-data' \
    -H 'anthropic-version: 2026-10-21' \
    -H "Authorization: Bearer $ANTHROPIC_API_KEY" \
    -F 'files[]=@/path/to/file'
```

`anthropic-version` is mandatory here because the optional `anthropic-beta: ce-plugins-2026-09-01` header is absent. This call is the Plugins API's Create Plugin endpoint, which Claude Platform (Claude Console) organizations and organizations with HIPAA readiness enabled cannot use.